**Why single sign-on and tenant administrator changes may be missing from your Claude for Government feed**

If a SIEM fed by the Claude for Government Compliance API shows no record of single sign-on being configured, a tenant administrator being added, or a tenant-wide setting being changed, check where the API key was made. Keys from an organization admin portal do not receive this activity; only keys made in the tenant admin portal do. With a tenant-portal key, those changes arrive in the Tenant category as `tenant.sso_configured`, `tenant.admin_added`, and `tenant.config_set`.